### `Cloud gateway <url> no longer accepts this session` in Claude Code

Claude Code exits with the following message when a Claude apps gateway stops accepting the saved session:

```text
Cloud gateway <url> no longer accepts this session. Start `claude` and sign in again with /login.
```

This form is used in a non-interactive run, in a background or other unattended session, and in any `claude` subcommand other than `claude auth`. An interactive start shows `Cloud gateway session expired — run /login to reconnect.` instead. To fix the exit, start `claude` in the same environment, run `/login`, and then rerun your command.